The conversation is the place to request larger changes in Claude Design, Claude's prototyping feature that lays each screen on its own artboard on a canvas. A new state or another alternative layout counts as this kind of change. A typical request reads: "Show how this page handles the empty state, the error state and a loading state. Put each on its own artboard next to the current one." Smaller changes go a different way, either by hand on the canvas or through a comment on a single element.